**Decision Guide: Should This Claude Feature Be a Workflow or an Agent?**

Use this guide when a feature built with the Claude API needs more than one request. A workflow runs Claude through steps fixed beforehand, while an agent receives a goal and tools and finds its own way. The deciding factor is your own understanding of the task, and three questions test it.

**1. Can you picture the exact flow or steps that Claude should go through to solve the problem?**
If you can, build a workflow.

**2. Does your app's UX (its user experience) constrain users to a set of tasks?**
If it does, a workflow is again the fit. Either this condition or the first one is enough.

**3. Are you unsure exactly what task, or what task parameters, you will be giving to Claude?**
If so, build an agent.

**Applying the questions**

Consider a web app in which a user drags and drops an image of a metal part and receives a STEP file, an industry standard for 3D models. The developer has a pretty good idea of exactly what to do once an image file arrives, and can easily write that handling out in code as a predefined series of steps. The first question gets a yes, and the app is a perfect candidate for a workflow.

The third question would matter only if the developer could not say in advance what Claude would be asked to do or with what parameters. In the drag-and-drop app, the task is known before any user arrives: an image comes in, and a STEP file goes out.